**Bedrock user here. Does the Java v3 `Optional` change reach `BedrockBackend`, or only the direct API backend?**

It reaches both. In v3 of the Anthropic Java SDK, `apiKey()` and `awsCredentialsProvider()` on `BedrockBackend` return an `Optional`, where v2 returned the value itself, or `null` when there was none.

On `AnthropicBackend`, `apiKey()` and `authToken()` now return `Optional<String>`. Each returned a `String` in v2, and that string was `null` when the backend held no credential of that kind. `apiKey()` on `AwsBackend` and on `BedrockMantleBackend` already returned an `Optional`, so calls to those two need no edit.

```java
// v2, backend is an AnthropicBackend
String apiKey = backend.apiKey();
if (apiKey != null) {}

// v3
Optional<String> apiKey = backend.apiKey();
if (apiKey.isPresent()) {}
```